Finding old memory files in a sandbox that no longer serves any session points to a worker that exited before its teardown ran. Normally a self-hosted Claude Managed Agents worker (beta) removes its working copy on finishing with the session, having synced changes back while it served that session. Anthropic hosts the memory stores themselves and their version history, but cleaning up the stray copy falls to the developer. The location to check is `/mnt/memory/`.